**Tool activity across the three chat quickstarts**

The Chat SDK, assistant-ui, and CopilotKit quickstarts for Claude Managed Agents (beta) each present tool activity in their own way:

- **Chat SDK (research analyst):** a live feed shows tool calls while the reply streams.
- **assistant-ui (spreadsheet analyst):** the session event log is converted into messages and tool cards.
- **CopilotKit with AG-UI (personal finance assistant):** custom tools render interactive charts inline in the conversation.

The apps are in Anthropic's `anthropics/claude-quickstarts` repository, under `managed-agents/`.